**Quick status check on programmatic tool calling: release stage, platforms, data retention?**

Release stage: stable. Programmatic tool calling, where Claude's code calls your tools from inside a code execution container, is stable on each platform that offers it:

- Claude API
- Claude Platform on AWS
- Claude Models on Google Cloud (Anthropic managed)
- Microsoft Foundry (hosted on Anthropic)

Retention: the feature is not eligible for zero data retention (ZDR). It is built on code execution containers, and data is retained for up to 30 days. Using it also requires the code execution tool with version `code_execution_20260120` or later, along with a supported model.